**Why matching Agent SDK configurations can miss each other's cache**

A team may run many Claude Agent SDK sessions with the same appended instructions and find that they don't reuse one cached system prompt. With default settings, the cause can be a path that sits earlier in the prompt than those instructions: the location of the auto memory directory. When that location isn't the same in two sessions, their system prompts aren't identical and no cache entry is shared. The component that inserts the location before the `append` text is the `claude_code` preset, the Claude Code CLI's system prompt as offered in the SDK.